Someone may later ask why a feature never received a Privacy Impact Assessment (PIA). To leave an answer on file, Claude is told to write a one-paragraph note explaining the reasoning and to say that a PIA doesn't appear to be needed. This applies only when both tests come up empty: no statutory trigger is present, and the team's own house trigger is not met. The instruction is part of pia-generation, a skill in Anthropic's claude-for-legal privacy-legal plugin.